**`thread_unsupported_request` in Message Threads (beta)**

`thread_unsupported_request` is the 400 `error_code` for a Claude Messages API request that uses something message threads can't handle. Message threads (beta header `message-threads-2026-08-12`) keep a conversation server-side through the `thread` field. When `error.details.unsupported` is present, it names the feature at fault. Remove that feature, or send the request without `thread`. Treat any `unsupported` value you don't recognize as an instruction to send without `thread`. A fifth `cache_control` breakpoint on a threaded request is one trigger.